A recipe-planning app asks Claude for a week of meals as JSON and shows the result as it arrives. Now and then the connection drops partway through, and the logs blame the client's 20-second idle timeout.

The app is streaming structured outputs, the Claude API capability that makes Claude's responses follow a JSON schema. Streamed structured outputs come in pieces, and the size of those pieces might change, so the client shouldn't count on a steady rhythm. When a pause runs long, the API sends `ping` events. Two pings can be 30 seconds apart, which means a 20-second timer can fire on a healthy stream.

The fix is to raise the idle timeout above 30 seconds. With that setting, the gap between `ping` events no longer looks like a dead connection, and the meal plan can finish arriving.